**Pause and resume requests to the Claude Meetings assistant**

A logged request to pause or resume the Claude Meetings assistant is not proof that the assistant actually paused or resumed, since Anthropic's Compliance API captures the request and it might not take effect. When a person in the meeting addresses the assistant directly and asks it to pause, the system is listed as the actor. These entries appear in `GET /v1/compliance/activities` as `meeting_assistant_updated` activities whose `action` is `paused` or `resumed`.